**Q: Can I control individual actions of a Claude connector, or is it all or nothing? I'd also like Claude to check with me even when I'm in Auto mode.**

The control is finer than on or off. Open the connector's page from claude.ai/customize/connectors/yours and look under **Tool permissions**. Tools are the actions Claude can take in the service, and you can set a permission for each group of tools or for a single tool. The choices are **Always allow**, **Needs approval**, **Always ask**, and **Blocked**. To have Claude ask for approval even in **Auto** mode, select **Always ask**. Not every account has that option, so it may not appear for you.